A bookkeeper for a small plumbing firm has a multi-page scan of supplier invoices. He wants one function that takes the file's path and hands back all the words as a single block he can search.

The PDF skill's REFERENCE.md in the research-agent demo of anthropics/claude-agent-sdk-demos defines `extract_text_with_ocr(pdf_path)` for scanned PDFs. OCR means optical character recognition, the reading of text from images.

```python
import pytesseract
from pdf2image import convert_from_path

def extract_text_with_ocr(pdf_path):
    images = convert_from_path(pdf_path)
    text = ""
    for i, image in enumerate(images):
        text += pytesseract.image_to_string(image)
    return text
```

First, `convert_from_path(pdf_path)` converts the PDF to images. The function then starts with an empty string, loops over the images, and runs `pytesseract.image_to_string(image)` on each one. Every result is appended to `text`, and the function returns that combined string. The bookkeeper passes in the path of his invoice scan and searches the value that comes back.